For a class project, Wei is teaching an ESP32 to receive files from Claude's desktop app. She has the opening handshake working but doesn't know what each file looks like on the wire, or what number to send back.

The Hardware Buddy BLE protocol, set out in REFERENCE.md of anthropics/claude-desktop-buddy, sends each file of a folder push in three steps. The desktop announces the file with its `path` and `size`, sends repeated base64 chunks, and finishes with `file_end`. The device acknowledges every message:

```
desktop:  {"cmd":"file","path":"manifest.json","size":412}
device:   {"ack":"file","ok":true}
desktop:  {"cmd":"chunk","d":"<base64>"}
device:   {"ack":"chunk","ok":true,"n":<bytes_written_so_far>}
          ...repeat chunk until file is done...
desktop:  {"cmd":"file_end"}
device:   {"ack":"file_end","ok":true,"n":<final_size>}
```

The `n` field is a counter whose meaning depends on the ack. In a chunk ack, Wei reports the bytes written so far. In the `file_end` ack, she reports the file's final size.